# How to Get Time on the MCP Auth IG Call

The Auth IG Call is the recurring meeting of the Model Context Protocol (MCP) Authorization Interest Group. It holds a fixed slot every 2 weeks, lasts 45 minutes, and is assembled from whatever its agenda contains. These steps lead to a place on that agenda.

1. **Join the channel.** Go to `#auth-ig` on the MCP Contributors Discord. It is the only channel for MCP authorization discussion.
2. **Find or start your topic thread.** The channel uses one thread per topic, such as a draft name, a deployment pairing, or the number of a SEP (a proposal in MCP's SEP process). Per-topic channels do not exist.
3. **Wait for the agenda thread.** A facilitator opens one in `#auth-ig` before each call.
4. **Reply with three things.** State your topic, your ask (feedback, decision or awareness), and how much time you need. Anyone may do this.
5. **Look for your slot.** The facilitators settle the agenda and assign time slots ahead of the call.

Typical slots are a problem pitch, a progress update on a SEP or an ext-auth draft (an authorization extension specification), a demo of a prototype or reference implementation, and a deployment or interoperability report.

A call with a thin agenda is cancelled, and the notice appears in the agenda thread. The slot itself is kept for the next occasion, so check the thread before you plan to attend.

Attendance is optional, and asynchronous contributions in Discord threads are valued just as much. To catch up on a call you missed, read the notes in its agenda thread, which is also linked from the modelcontextprotocol GitHub Discussions.